Brightloom sells a pattern-writing assistant to knitwear studios, which will soon pay for their own Claude usage. The developer types "Claude Patterns by Brightloom" into the registration form, with "Brightloom, the Official Anthropic Partner" as a fallback.

Neither works as the name of an OAuth app for Linked billing, the Claude API beta that bills customers' own Claude organizations. A name can't begin with "Claude," "Anthropic," or a look-alike of them, which rules out the first. It also can't place "official" next to either word, which rules out the second.

Customers read the name when they approve, so it should open with the product's name. "Example Analytics for Claude" shows the shape, and "Brightloom Patterns for Claude" follows it.